Tomás is reviewing logs from a browser automation that edits documents, and he sees keyboard requests written as "ctrl+a" in one place and "Backspace Backspace Delete" in another. He wants to know what the plus sign and the spaces mean.

Both come from the `key` action in the browser toolset of the Claude beta Messages API, which presses a key or a key chord, that is, modifiers combined with a key. A "+" combines modifiers with a key, as in "ctrl+a" or "cmd+shift+p". A space sequences presses one after another, so "Backspace Backspace Delete" presses Backspace twice and then Delete.

Common key names like "Return", "Tab", "Escape" and "BackSpace" are supported. The input type is `BetaBrowserKeyInput`, and each call is a `tool_use` block with `name: "key"` and `toolset_name: "browser"`.